# Email reply: "Can you send me a key for the provider block?"

Hi Daniel,

You asked for an Anthropic API key to paste into the provider block of your Terraform configuration. I won't send one. Anything written in the Anthropic provider block also ends up in plan files, so a key or token doesn't belong there.

You also offered to store our organization admin credential on the shared build runner. A long-lived admin credential shouldn't stay there. Provisioners, external data sources and other providers in the same configuration can read credentials from the environment.

For the Claude API, the method depends on who runs Terraform. When you run it yourself at a terminal, use a profile from `ant auth login`. For the build job, and any other automation, use Workload Identity Federation, which lets the job exchange its own identity token for an access token. Before setting up either one, look up which scope your resources need.

The build job needs a service account, a federation issuer and a federation rule to exist first. After that, the job does three things:

1. It saves the workload's identity token to a file.
2. It has a federation profile at `configs/<name>.json` in the configuration directory.
3. It sets `ANTHROPIC_PROFILE` to `<name>`.

Please check the job definition for `ANTHROPIC_API_KEY` and `ANTHROPIC_AUTH_TOKEN`, and remove whichever one it exports. A set variable beats the profile, and the provider gives no warning when that happens. The one exception is a `profile` argument in the provider block. With that argument, the block always uses the named profile and disregards every other credential in the environment.

Regards,
Ines